**Glossary: easily confused names around Claude Opus 4.8**

**Model ID.** The identifier that names a model on a given platform. Claude Opus 4.8 is `claude-opus-4-8` on the Claude API, Microsoft Foundry, Claude Platform on AWS and Claude Models on Google Cloud (both the Google managed and the Anthropic managed offering). Amazon Bedrock uses `anthropic.claude-opus-4-8`, and Amazon Bedrock (bedrock-runtime) uses `global.anthropic.claude-opus-4-8`.

**Alias, pinned snapshot.** Two terms that belong with model IDs. How all three work is explained on one Claude Platform page, "Model IDs and versioning": https://platform.claude.com/docs/en/about-claude/models/model-ids-and-versions.

**System prompt (Claude Opus 4.8).** The prompt that Claude Opus 4.8 runs with on claude.ai and in the Claude apps. Its text is published, and anyone can read it at https://platform.claude.com/docs/en/release-notes/system-prompts/overview#claude-opus-4-8.

**System card (Claude Opus 4.8).** A document about the model's safety evaluations and deployment decisions. It shares a word with the previous entry, but the two are separate publications. Someone who wants the wording used on claude.ai and the Claude apps needs the system prompt page; someone who wants to know how the model was evaluated for safety needs the system card.

**Legacy.** The label on Claude Opus 4.8, whose status is Active (legacy). The model was released May 28, 2026 and can still be used, though developers should consider migrating to Claude Opus 5.6, which is the current Opus model.